These model IDs share a capability on the Messages API: `claude-fable-5-2`, `claude-fable-5-1`, `claude-fable-5`, `claude-mythos-5-2`, `claude-mythos-5-1`, `claude-opus-5-6`, `claude-opus-5-5`, `claude-opus-5`, `claude-sonnet-5-6` and `claude-sonnet-5-5`. A refused request to one of them can be retried on another model within the same call, on the Claude API or Claude Models on Google Cloud (Anthropic managed). Three Fable, two Mythos, three Opus and two Sonnet models make up the supported set for server-side fallback, which is in beta.